A cloud engineer inherits a half-finished ticket that reads "hooked up our own encryption key to Claude, still needs testing." He wants to learn whether that test ever ran.

The Claude Compliance API records events for CMEK (customer-managed encryption key) external key configs under four activity types. `org_external_key_created`, `org_external_key_updated` and `org_external_key_deleted` mark a config being created, updated and deleted. `org_external_key_validated` means the config was validated against the customer's KMS, or key management service.

The last type answers his question, so he filters the activities endpoint on it:

```http
GET /v1/compliance/activities?activity_types[]=org_external_key_validated
```

For the full history he puts all four names in the `activity_types[]` array and follows pages until `has_more` is `false`.